**Q: What does the product-legal interview ask about launch intake?**

Part 2 of the cold-start-interview skill, in the product-legal plugin of Anthropic's claude-for-legal repository, has Claude ask "How do launches get to you?" and cover three points. The first is which launch tracker you use: Jira, Linear, Asana or a spreadsheet. The second is whether product managers know to loop product counsel in, or whether counsel finds out from the launch calendar. The third is how much lead time counsel usually gets and whether it is enough. If you upload an existing launch review framework that covers these points, Claude is told to confirm what it found and skip the corresponding questions.